**Q: Anthropic approved our customer for the Cyber Verification Program, yet their user profile in the Claude API still says `pending`. I thought pending only meant nobody had decided. And how is that different from `rejected`?**

`pending` covers two situations. When nothing in the profile's standing is `active`, a `programs.cyber.status` of `pending` means either that an application or enrollment is under review, or that what Anthropic approved does not yet apply to this profile. Either way, the profile is not in the program yet and something is still awaited.

`rejected` means that the profile is not in the program and nothing is awaited, because Anthropic declined or withdrew an earlier approval. Confirm either value by retrieving the profile without a user-profiles beta header, since list and update responses can show a non-`active` status for a profile that reads `active` when retrieved.